# Version notes: session stores in the TypeScript Agent SDK

Three version thresholds affect teams that use a `SessionStore`, the adapter interface through which the Claude Agent SDK for TypeScript mirrors transcripts to an external backend. The first two concern the temporary config directory that the SDK creates, and seeds from your real config directory, when a run resumes from the store.

**v0.3.222: user settings are copied.** Earlier versions seeded the temporary directory with credentials and `.claude.json` only. From this version, the user `settings.json` is copied as well, so authentication configured in settings, such as `apiKeyHelper`, works on a resume from the store.

**v0.3.232: the marketplace alias is stripped.** The copied `settings.json` is not identical to the original. The SDK removes the keys that misbehave under a temporary config directory, namely `enabledPlugins`, `extraKnownMarketplaces`, `additionalMarketplaces` (an alias of `extraKnownMarketplaces`), and a `CLAUDE_CONFIG_DIR` entry in the file's `env` block. Versions before this one left the `additionalMarketplaces` alias in place.

**v0.3.345: minimum for the conformance suite.** `runSessionStoreConformance`, exported from `@anthropic-ai/claude-agent-sdk/testing`, needs this version or a later one. It verifies that an adapter's `append`, `load` and optional methods meet their behavioral contract, and it automatically skips the tests for optional methods that the adapter doesn't implement. The Python SDK ships a conformance suite too. In a TypeScript test file the call looks like this, with `MyStore` standing for your adapter:

```typescript
import { runSessionStoreConformance } from "@anthropic-ai/claude-agent-sdk/testing";

runSessionStoreConformance(() => new MyStore(), { test });
```

The factory in the first position must return an empty store, and `test` is the function that your test runner provides.